**Q: My terminal supports OSC 7501 and I already have `allow-passthrough on` in tmux. Claude Code's session status still isn't showing. Wrong tmux flag?**

The flag is fine, but it doesn't apply here. OSC 7501 is the Program Status Protocol that lets a terminal display whether a Claude Code session is working, waiting on you, or done. When Claude Code runs inside tmux, it asks tmux whether the protocol is supported, and your outer terminal is never the one checked. The `allow-passthrough` option has no effect on that check; it matters for other things, such as getting desktop notifications out to Ghostty, Kitty, or iTerm2. To see the status in your terminal, start the Claude Code session outside tmux, on v2.1.295 or later.